The `tags` object in the Compliance API holds the labels that users have set on a claude.ai chat. Both List chats and Get chat messages return it, and it maps each tag's key to that tag's current value:

```json
{"cost_code": "CC-4410"}
```

Users can tag only chats that aren't in a project, and the feature is limited to eligible Claude Enterprise organizations.